Each minute, an organization on the Claude API can push its token usage of a model as far as one step beyond its recent per-minute peak, where a step is the permitted increment of growth. As successful usage sets higher peaks, the ceiling moves up with them, and the rise ends once the ceiling reaches the organization's rate limit. This moving ceiling, equal to the highest recent per-minute usage of the model plus a step, is the organization's ramp limit for that model.